**What happens to `fallbacks` and `speed` on a Claude fallback credit retry?**

*I copy the refused request, swap the model and attach the token. The original had `fallbacks` and `speed: "fast"`. Keep both so it matches?*

Copying everything goes wrong here. In the Claude API's fallback credit beta, where a retry on a fallback model redeems a refusal's token, these two fields have their own rules.

`fallbacks` has to go: the retry must remove it.

`speed: "fast"` works in one direction only. A retry may drop it, but may not add it when the refused request didn't have it. Since your original did include it, you can keep it only if the fallback model has fast mode. For a fallback model without fast mode, take it out.